**Q: Stopwatch says my Claude API endpoint got quicker. What more proof could a reviewer want?**

A reviewer should want proof that the answers didn't get worse. A latency win on the Claude API needs two pieces of evidence, both gathered on your real workload. One is a measurement showing the wait fell, which is what your stopwatch offers. The other is a result from the project's eval, the tests that score answer quality, showing that quality held.

If your project has no eval, the second piece can't be supplied. The change then stays a proposal, and any timings you share should be labeled "quality not checked" so nobody reads them as a confirmed improvement.